**`defer_loading`: does it trim the request or the context window?**

The context window only. In the Claude API's tool search feature (Claude 4.5 and later models), a tool marked this way stays out of Claude's context until a search discovers it:

```json
{
  "name": "search_files",
  "description": "Search through files in the workspace",
  "input_schema": {
    "type": "object",
    "properties": { "query": { "type": "string" } },
    "required": ["query"]
  },
  "defer_loading": true
}
```

The request itself is not trimmed. Every call must still carry the complete definition of each deferred tool in `tools`. The API needs those definitions server-side for two jobs: running the search, and expanding `tool_reference` blocks (the pointers to discovered tools) into full definitions for Claude.